A tools developer maintains an internal launcher that signs employees in to Microsoft, receives an access token, and then starts other programs. She wants the launcher to start a terminal coding assistant too, handing over the token it already holds.

Bearer token authentication in Claude Code on Microsoft Foundry is meant for this case: another process, such as a host application or a sign-in script, has already obtained an access token. She sets `ANTHROPIC_FOUNDRY_AUTH_TOKEN` to a token that Microsoft Entra ID issued for her resource. In Bash or Zsh:

```bash
export ANTHROPIC_FOUNDRY_AUTH_TOKEN=your-entra-access-token
```

In PowerShell:

```powershell
$env:ANTHROPIC_FOUNDRY_AUTH_TOKEN = "your-entra-access-token"
```

Claude Code sends that value on every request as the `Authorization: Bearer` header. The variable takes precedence over an API key and over the Azure SDK default credential chain.